`no route for host` in the log of mcp-proxy, Anthropic's MCP tunnel proxy, goes together with `502 No route configured for host` on the caller's side. Both mean that `tunnel_domain` in the proxy config is missing or wrong. The `/create-docker-mcp-tunnel` command says to set it to the exact domain shown on the tunnel detail page in the Claude Console and then restart the proxy:

```bash
docker compose restart mcp-proxy
```